**Q: I already signed in to Sentry through the Claude Code plugin, and now the Sentry triage quickstart opened a second browser login. My first login must have failed, right?**

No, the second authorization is expected. The guided setup of the Sentry triage quickstart for Claude Managed Agents has two browser authorizations. The first is for Sentry's Agent Plugin for Claude Code, which serves the setup conversation. The second opens during `./agents/setup.sh`. Claude Code owns the plugin's OAuth session and does not share it, so the scheduled agent cannot reuse that login. Scheduled Managed Agents sessions need their own credential, stored in an Anthropic vault, and the second authorization provides it.